**Q: How does srt's `filesystem.disabled` interact with `filesystem.default: "allow"`? Also curious about linked folders on macOS.**

In Anthropic Sandbox Runtime (`srt`), `filesystem.default` decides whether a path that no list names is writable, and `filesystem.disabled` interacts with it in two ways. Setting `filesystem.disabled: true` ignores every filesystem list. Setting `disabled: false` wins over `filesystem.default: "allow"`.

On the second question: with `filesystem.default: "allow"` on macOS, a path in `denyWrite` (the list of paths denied for writing) also holds through a linked folder.